**Which parameter makes Claude return an edited image?**

*I want to send a product shot to Claude Opus 5.6 through the Messages API and get it back with the background removed. I can't find the option.*

You can't find it because Claude doesn't do this. With images, Claude is an understanding model only: it interprets and analyzes the pictures you send. Generating, producing, editing, manipulating, or creating images is beyond what it can do, so background removal has to happen in a different tool. Claude can still help with the analytical side, such as describing your product shot or comparing a before and after version sent together in one request.